For people who want an AI assistant such as Claude to reach employee and HR data through natural-language requests, the Claude Marketplace has a listing that covers this purpose. The listing says the connector lets assistants both access that data and manage it. The product is Zoho People, and the MCP connector that provides the link is called the Zoho People MCP Server.